A freelance consultant finishes a promising call with a new client. She wants the company, the person she spoke to, the possible deal and a reminder to send a proposal all entered in her customer system, and she expects to revise them next week. That system is Salesflare, a CRM for small and medium-sized B2B businesses.

The Salesflare connector for Claude has one create tool and one matching update tool for each of those four record types:

- Accounts: `create_account` and `update_account`
- Contacts: `create_contact` and `update_contact`
- Opportunities: `create_opportunity` and `update_opportunity`
- Tasks: `create_task` and `update_task`

Today's entries call for the four create tools, and next week's revisions call for the four update tools. The connector writes data according to the permissions of the connected Salesflare user.